**Planning the tool list ahead on Vertex and Bedrock Mantle**

An application that calls Claude through Vertex or Bedrock Mantle needs to know at the outset every tool it might switch on during a conversation. A full definition cannot be delivered in a `tool_addition` block there, so each candidate goes into `tools[]` first, marked `"defer_loading": True` when it should begin hidden, and is later added by name. The limit comes from the single header those platforms accept for the mid-conversation tool changes beta, `mid-conversation-tool-changes-2026-07-01`, which supports changes by reference only. A supported model is needed as well, and Claude Sonnet 5 is not one.